`HttpClient` defines what a developer's own class must implement to serve as a completely custom HTTP client for the Anthropic Java SDK. The interface is the middle step of three. First, the build replaces `anthropic-java` with `anthropic-java-core`. Then the developer writes the class that implements `HttpClient`. Last, the application constructs `AnthropicClientImpl` or `AnthropicClientAsyncImpl` using that class.

```kotlin
implementation("com.anthropic:anthropic-java-core:3.27.0")
```